On June 1, a developer whose Claude Max billing cycle turns over on the 9th might expect a fresh $100 USD of Claude API credits and find none. Included credits for Max, Ultra, and Team plans arrive with the billing cycle (monthly for annual plans), so this developer's refresh comes with the cycle that begins on the 9th. What does reset on June 1, as on the first day of every calendar month, is the organization's monthly spend cap on Claude Platform.